A developer of an internal translation tool wants to read earlier prompts and replies. He also assumes that changing a retention setting next quarter will clear anything stored.

Both ideas need checking against Enterprise Frontier Safeguards (EFS), in beta on Claude Models on Google Cloud (Anthropic managed). Once an organization gets EFS access, workspaces configured to retain data may keep copies of API requests and responses. That applies whether retention uses Anthropic-managed storage or the company's own bucket.

His team can read a copy in only two cases: **Safety Case and Transcript storage** is connected, or Anthropic flags the copy for the team's review. To read copies without waiting for a flag, the team must connect that storage.

His cleanup plan won't work, because reconfiguring workspace or organization settings later leaves copies already kept in place.